An app developer's 60-word script looks as if it should fit two clips, but its sentence break falls unevenly, after word 28. The QuickDesign skill (quickdesign plugin, anthropics/claude-plugins-community) works through an example with these numbers for Seedance 2.0.

At 2 words per second, 60 words make 30s of speech. The first segment holds 28 words and runs 14s for 560 credits. The remaining 32 words would need 16s, which exceeds the 15-second limit, so they are re-split into two segments of 16 words, each 8s and 320 credits.

The result is 14s + 8s + 8s = 30s for 1200 credits. Rounding each of the three segments to 15s, which the skill calls the naive approach, would cost 1800 credits. The tight plan saves 600 credits.